**Seven records on a page of 100: is the list over?**

A request to `GET /v1/compliance/organizations/{org_uuid}/user_preferences` with the largest page size, `limit=100` (the default is 20), might return seven records or none at all. On this beta Claude Compliance API endpoint for Claude Enterprise organizations, that count says nothing about whether you have reached the end. Keep going by copying the returned token, unaltered, into the `page` parameter. The signal to stop is `next_page` coming back `null`, at which point `has_more` is also `false`.